**An HTTP 400 or rejection when adding a service account to a workspace**

Archiving on either side blocks a new membership. A target workspace that has been archived produces a 400 response, and a service account that has been archived is turned away because it cannot join a workspace. When a request to `POST /v1/organizations/service_accounts/{service_account_id}/workspaces` fails, the archive state of both objects is worth checking. These rules apply to Add Workspace To Service Account, a beta organization method of the Claude API.